**Q: Valid values for `allowed_callers` on the computer, memory and text editor tools? Same list for each?**

The list is the same for these four definitions. In the Claude API beta Messages endpoint (POST `/v1/messages`), `computer_20241022`, `computer_20250124`, `memory_20250818` and `text_editor_20241022` each accept an optional `allowed_callers` array. Its values can be:

- `"direct"`
- `"code_execution_20250825"`
- `"code_execution_20260120"`
- `"code_execution_20260521"`

The last three name versions of the code execution tool. The oldest code execution version, `code_execution_20250522`, is not among the accepted values. Since the field is an array, wrap even a single value in brackets. This memory tool definition lists two callers:

```json
{
  "type": "memory_20250818",
  "name": "memory",
  "allowed_callers": ["direct", "code_execution_20260120"]
}
```